**Q: A colleague says an impressive, technical-sounding description is the safest bet for a Claude skill. Right?**

No. Anthropic's guide to building skills for Claude lists that style among its three examples of bad descriptions:

```
# Too vague
description: Helps with projects.

# Missing triggers
description: Creates sophisticated multi-page documentation systems.

# Too technical, no user triggers
description: Implements the Project entity model with hierarchical relationships.
```

The third is your colleague's approach: it is heavy on technical language and gives no user triggers, the conditions that say when the skill applies. The second sounds polished but also lacks triggers. The first is simply too vague. A description is required to state both what the skill does and when to use it.